**Conversation flow in "Tool search with embeddings"**

"Tool search with embeddings," a Claude Cookbook recipe published November 24, 2025, describes a five-step conversation flow for client-side tool search in Python. First, Claude starts with only `tool_search`, a meta-tool for finding other tools. Second, when Claude calls it, the application runs semantic search over its tool library and returns the matches. Third, Claude can use those discovered tools immediately. Fourth, the application executes each discovered tool that Claude calls, with mock responses in the demo. Fifth, the loop repeats until Claude has a final answer. This is the intended design, although the sample code also sends the full library in `tools`.